Once a human has approved a drafted employment policy, it passes to the handbook-updates skill, which diffs it against the current handbook and flags what changes. Telling employees about the policy is left to HR. A company that expands into new states or countries needs to run the drafting again, because only jurisdictions in its existing footprint are covered. These limits and the handoff are set out in `policy-drafting`, a skill in the employment-legal plugin of Anthropic's anthropics/claude-for-legal repository, which drafts policies but neither approves them nor rolls them out.